**Q: Quick one. We offer ZDR to end customers on Claude Models on Google Cloud (Anthropic managed). Which terms do we accept, and is it different on Claude Platform on AWS?**

The step is identical on both. For zero data retention (ZDR) for end customers, you accept the **Platform Zero Data Retention terms**, and the place to do that is the Verification Portal. This holds for Claude Models on Google Cloud (Anthropic managed) and for Claude Platform on AWS alike. Look up how to open the portal on your particular platform. Also, if you offer ZDR, work out with your Anthropic account team how to separate traffic before you link anything for user profiles.